The front-office PCs at a dental chain all run Windows, and Marcus, the systems engineer, wants to push one set of Claude Desktop settings to every machine before the Claude Enterprise HIPAA configuration is applied. He isn't sure which part of the registry the app reads.

On Windows, a Claude Desktop policy consists of registry values that the device management tool writes under `HKLM\SOFTWARE\Policies\Claude`. Anthropic's sample for Cowork (local mode) in a HIPAA-ready organization sets four values, all as strings:

```reg
Windows Registry Editor Version 5.00

[HKEY_LOCAL_MACHINE\SOFTWARE\Policies\Claude]
"forceLoginOrgUUID"="xxxxxxxx-xxxx-xxxx-xxxx-xxxxxxxxxxxx"
"isLocalDevMcpEnabled"="false"
"isDesktopExtensionEnabled"="false"
"otlpContentCapture"="[]"
```

Marcus swaps the placeholder for the real organization ID and keeps `false` and `[]` as quoted strings, as the sample does. The sample is a recommended starting point, so his organization still has to confirm that it fits its environment.